**When the callback URL answers with a redirect**

Marcus added an internal-address blocklist to the MCP server he writes for a build system. His HTTP client still follows redirects, which he kept so that subscribers who move their endpoints continue to get webhooks.

The MCP Events extension (SEP-3415, 2026-10-05) rules that out: webhook delivery requests MUST NOT follow HTTP redirects. The reason is server-side request forgery (SSRF). The server validates the callback URL's resolved IP against the blocklist, but a redirect can target an internal address and so bypass that check.

Marcus turns off redirect following in the client that sends deliveries. The `verification` challenge POST and the fetch of `/.well-known/mcp-webhook-receiver.json` use the same SSRF-hardened path. Subscribers register, through `events/subscribe`, the `https` URL that accepts the POST directly.